# What a session memory summary contains

Compaction replaces a long chat history with a shorter summary so that a conversation with Claude can continue without exceeding its context limit. The Claude Cookbook recipe "Session memory compaction" (published January 16, 2026, written for the Anthropic Python SDK with `claude-sonnet-4-6`) produces that summary with a prompt named `SESSION_MEMORY_PROMPT`. The prompt requests a structured document with six headings:

```
## User Intent
## Completed Work
## Errors & Corrections
## Active Work
## Pending Tasks
## Key References
```

Four of these headings trace the work from the first request to what remains undone.

**User Intent** holds the request as the user first made it, along with any later refinements. Key requirements go in as direct quotes. A goal that shifted during the conversation is recorded as a progression, so the summary shows how the aim evolved.

**Completed Work** covers actions that succeeded, and the prompt's instruction is to "Be specific." An entry states what was created, modified or deleted, gives exact identifiers such as file paths, record IDs, URLs and names, and lists the values, configurations or settings that were applied.

**Active Work** describes what was underway when the session ended: the specific task, direct quotes that mark exactly where it stopped, and any partial results or intermediate state.

**Pending Tasks** is reserved for remaining items that have not been started. The prompt asks Claude to separate those "explicitly requested" from those "implied/assumed."

The boundary between the last two is whether work has begun. A half-written chapter belongs under Active Work with a quote of its stopping point, while a requested epilogue that nobody has touched belongs under Pending Tasks.